The MCP Apps Working Group maintains the interactive UI extension of the Model Context Protocol (MCP), but core protocol ownership is outside its scope. Changes to base MCP semantics, transports, or lifecycle are proposed through the SEP process, the route for MCP proposals. Ownership of such changes lies with the relevant group or with the Core Maintainers, not with the MCP Apps Working Group.